Claude Sonnet models each receive a tool use system prompt, included automatically by the Claude API when at least one tool is provided. Its token count for `tool_choice` `auto` or `none`, followed by `any` or `tool`, is 354 and 474 on Sonnet 5, 497 and 589 on Sonnet 4.6, 496 and 588 on Sonnet 4.5 (retired, except on Amazon Bedrock's bedrock-runtime), and 313 and 315 on Sonnet 4 (retired, except on Claude Models on Google Cloud (Google managed)). Sonnet 5.6 uses 285 and Sonnet 5.5 uses 286 for `auto` or `none`, with no `any`/`tool` count listed.